**If I add `-R` to the `Subsystem sftp` line and keep the SFTP log, Claude Desktop's SSH remote sessions are read-only and fully logged, right?**

Neither holds. Options on the `Subsystem sftp` line in `sshd_config`, including `-R` for read-only access, don't limit everything a session does with files, and the SFTP log misses some files. Claude Code runs on the host and reads and edits files there directly. Claude Desktop itself can also list and read files on the host without using the host's SFTP service.

For a record of which files a remote session reads or writes, audit file access on the host itself. On Linux, `auditd` is one tool for that.